A developer at a game studio runs a wall display of recent Claude events in the organization. She has two design questions: how soon a new event can show up, and how far back a year-over-year chart can reach.

Her data comes from the Activity Feed of the Compliance API (`GET /v1/compliance/activities`). An activity becomes queryable within 1 minute of occurring, so a display that polls the feed stays close to current. Two kinds of event fall outside that promise and can take longer: some `ccr_session_deleted` activities, and Security posture activities. The display should not treat their absence after a minute as proof that they did not happen.

For history, activities are retained for 6 years, which sets the longest span that her chart can draw from the feed.